**Troubleshooting outcomes in Claude Managed Agents**

These entries cover sessions that use outcomes, the beta Managed Agents feature in which a grader scores the agent's deliverables against a rubric and reports through `span.outcome_evaluation_*` events.

**Symptom: the result is `failed`, and the session went `idle`.**
The value means that the rubric does not apply to the deliverables. Check whether the `description` and the `rubric` in your `user.define_outcome` event contradict each other, for instance a description that requests one file format while the rubric grades a different one. Work that merely needs improvement comes back as `needs_revision`.

**Symptom: `max_iterations_reached` arrived, yet the session is not `idle`.**
One closing acknowledgment turn comes first, and the transition to `idle` follows it. The grader does not evaluate again, so a listener waiting for one more verdict is waiting for something that will not run.

**Symptom: `outcome_evaluation_start_id` is an empty string.**
The session was interrupted before any `span.outcome_evaluation_start` event fired. A `user.interrupt` pauses the current outcome and produces an end event with `result` set to `interrupted`, whether or not grading had begun. Code that pairs end events with start events has to allow for this case. You can now start a new outcome.

**Symptom: `span.outcome_evaluation_ongoing` events repeat with no feedback in them.**
They are heartbeats that signal a working grader. Its reasoning is not exposed, and the summary arrives in the `explanation` of `span.outcome_evaluation_end`.

**Symptom: the session is idle, but an expected output file is absent from the Files API list.**
Listing can trail the idle transition by a few seconds. Wait briefly and repeat the list request. When the file does appear, its upload is complete and it can be downloaded by ID.